**What can I actually build on Claude Platform on AWS after leaving Amazon Bedrock? Feature list, please, not billing talk.**

Three capabilities come with the move:

- **Agent Skills for document generation**, covering PowerPoint, Excel, Word and PDF files.
- **Code execution**, which runs in a sandbox that Anthropic manages.
- **More Claude API beta features**, which you turn on by sending the `anthropic-beta` header with a request.

Claude Platform on AWS has its own feature limitations, so check them before designing around a particular beta feature. The move also takes integration work: the base URL, SigV4 service name and model IDs change, and inference and resource requests need the `anthropic-workspace-id` header.